**Why two Claude Console users can see different things on Claude Platform on AWS**

Two people with the same Console role may find different contents on the **Agents**, **Credential vaults**, or **Workspaces** pages of Claude Platform on AWS, since each principal's AWS IAM policies decide what is viewable and manageable there. The role selected at sign-in sets the broader reach. Read access to rate limit, cost, and usage information comes with **Developer**. Access to all Console pages and settings available for Claude Platform on AWS comes with **Admin**.